**Reference: what Claude can manage through the Millentic connector**

The Millentic connector, listed in the Claude marketplace, gives Claude tools for working on a company's Millentic setup. One kind of resource is the Millentic Interface, an internal app that Claude builds from a description. Claude can create and edit the rest of the setup as well:

- saved queries and models, which keep business logic in one place
- dashboards
- scheduled automations
- forms
- reports, which deliver recurring analysis

The tools named in the listing include the following, grouped here by name.

| Group | Tool names |
|---|---|
| Creation | `create_agent`, `create_automation`, `create_dashboard`, `create_form`, `create_interface`, `create_model`, `create_report`, `create_workspace` |
| Deletion | `delete_agent`, `delete_automation`, `delete_dashboard`, `delete_form`, `delete_interface`, `delete_model`, `delete_report` |
| Names mentioning queries | `construct_query`, `analyze_query_performance`, `compare_model_to_query` |
| Names mentioning access | `configure_form_access`, `configure_interface_access` |
| Names beginning with "add" | `add_interface_asset`, `add_resources_to_workspace` |
| Others | `apply_source_replacement`, `close_form` |

The listing makes two statements about how changes are governed. First, every change made through the connector follows the permissions of the user's Millentic account. Second, Millentic resources keep a full revision history. Both are Millentic's claims as published in the listing.